A landscape-design app built on Claude Platform has a garden-center chain that wants to keep its data in its own storage. The developer's plan waits on the chain's IT team to produce an encryption key first, and launch has slipped twice.

With Enterprise Frontier Safeguards (EFS), that wait is avoidable. When a customer holds their own Amazon S3 or Google Cloud Storage bucket, sending key setup instructions and adding the customer's key are both optional. The developer can connect the bucket and create the linked workspace without either step.

If the chain does supply a key, two limits apply. It is separate from the bucket's key, and it protects only data written after it takes effect. During the beta, the vendor talks to its Anthropic account team before attaching a customer's bucket or registering their key.